Running a Zoom token-caching app together with its Redis cache calls for two containers. One uses the `redis:7-alpine` image with port mapping `"6379:6379"`. The other is built from `.`, maps `"8080:8080"`, and declares `depends_on` for redis. It reaches the cache through `REDIS_URL=redis://redis:6379` and receives `ZOOM_ACCOUNT_ID`, `ZOOM_CLIENT_ID` and `ZOOM_CLIENT_SECRET` from the environment. These services, named `redis` and `app`, make up the version '3.8' `docker-compose.yml` in the Server-to-Server OAuth with Redis example of the partner-built Zoom plugin in anthropics/knowledge-work-plugins.